**The `Gateway sign-in` line in `/status`**

`Gateway sign-in` is a line in the output of Claude Code's `/status` command that names the account a developer used to sign in to the organization's LLM gateway. It serves as the checkpoint for setting up company-account sign-in, which requires Claude Code v2.1.347 or later. After deploying the `inferenceIdpOidc` settings, the administrator has a developer sign in, run `/status`, and look for their account on that line.